**Q:** Why is my API total for `CC-4410` lower than the figure on the claude.ai spend page?

**A:** One likely cause is that the two count different tags. Usage and Cost Analytics API reports by project tag (beta, Claude Enterprise only) count only a project's own tags, meaning labels such as `cost_code` set on the claude.ai project itself. Usage outside a project has no tag value in these reports, even when its chat or session carries a tag, so it lands under `null`. The totals on the spend by project or tag page in claude.ai do include tags on chats and sessions. To get API totals that include them too, use the separate option for including chat and session tags in a report.